Jonah is a design student who has just unboxed a new Mac and wants help with his first coding project. Partway through a session, Claude Code stops and prints: `git is not installed on this Mac. To install it, run xcode-select --install, then try again.` He has never installed developer tools and wonders whether he needs to hunt for a download.

He does not have to search, because the Claude Code message carries its own fix. It says that git is missing from this Mac and names the command that installs it. Jonah runs it in a terminal:

```
xcode-select --install
```

When the installation has finished, he retries what he was doing in Claude Code. The message and its command are specific to a Mac that lacks git.